Developers who want transparent reasoning from Claude have two February 2025 Claude Cookbook recipes to choose from. For step-by-step reasoning with budget management, the one to read is "Extended thinking." If the application also calls tools and the reasoning should stay transparent across a multi-step workflow, the fitting recipe is "Extended thinking with tool use."